Femi runs a nightly dependency report as a cloud scheduled task in Claude Code. He is tidying up and plans to archive the old cloud environment that the report still uses, expecting the report to keep arriving.

It wouldn't, because archiving an environment turns off the cloud scheduled tasks that use it. Before he archives, Femi updates what depends on the environment:

* **Scheduled tasks**: he points the nightly report at another environment.
* **Running sessions**: he lets sessions that use the environment's network secrets finish, since archiving can end their access. Network secrets are API keys stored on the environment and attached to requests by Anthropic's agent proxy.
* **Unwanted secrets**: he deletes the ones he no longer wants, because they can stay stored after archiving.

With those done, he opens the environment for editing, selects **Archive environment**, and confirms.